Running code when a Zoom video session is joined or closed means registering a callback with the Video SDK UI Toolkit, imported as `uitoolkit`. The method for the join event is `onSessionJoined`, and the one for the close event is `onSessionClosed`. To stop listening, the app passes the callback to the matching `off` method, as the Zoom plugin in Anthropic's knowledge-work-plugins repository documents.

```javascript
uitoolkit.onSessionJoined(() => {
  console.log("Session joined");
});
uitoolkit.onSessionClosed(() => {
  console.log("Session closed");
});

// Unsubscribe
uitoolkit.offSessionJoined(callback);
uitoolkit.offSessionClosed(callback);
```